**Session creation blocked by duplicate skills in Managed Agents 0.20.0**

When session creation fails after a move from self-hosted Claude Managed Agents 0.18.0 to 0.20.0, compare the skills on the agent with those on its subagents. The newer release won't create a session if that set contains two different skills that are named identically. Renaming either skill resolves the conflict, and so does removing one. The field to compare is each skill's `name`, which 0.20.0 requires to be unique among an agent and its subagents.